`/fast` is the Claude Code command that turns on fast mode, and it respects `availableModels`, the model allowlist that administrators configure in managed or policy settings. If the model the session would run on after enabling fast mode is outside that list, the command refuses. The refusal message includes the text "is not in your organization's allowed models".